With a meeting starting shortly, a startup's only lawyer wants to try a contract review before spending time describing every negotiating position he holds.

He can skip that step. In the commercial-legal plugin from Anthropic's claude-for-legal repository, Part 2 of the cold-start interview (the first-run setup conversation) builds the playbook, the team's standard positions and fallbacks. It takes about 3-4 minutes and is optional: the interview asks "Do you want to build a playbook now?" and says to skip it if he just wants to try the other commands.

The trade-off is stated up front. A playbook makes the review skills, namely vendor-agreement-review, NDA triage and SaaS MSA review, work from his own positions and fallbacks instead of generic ones. Without it, those skills use defaults and tell him when they hit a position he hasn't set.